MCPs/Connectors, Enterprise Search ("Ask Your Org") and Claude in Chrome are Claude Enterprise integrations that involve third-party data flows, and Anthropic's Business Associate Agreement (BAA) does not cover those flows. Skills have a related status in Claude Enterprise: they are available to use but are not covered under the BAA.